Structured outputs, the Claude Platform feature that holds Claude's response to a JSON schema sent with the request, works with four Sonnet models and two Haiku models. The Sonnet IDs are `claude-sonnet-5-6`, `claude-sonnet-5-5`, `claude-sonnet-5` and `claude-sonnet-4-6`. For Haiku, the supported IDs are `claude-haiku-5-5` and `claude-haiku-4-5-20251001`.